While browsing Anthropic's GitHub repository anthropics/claude-for-financial-advisors, a client service associate named Priya sees one user repeatedly belittling another. She was not the target, and she would rather not call the person out where everyone can read it.

The repository's Code of Conduct lets her act as a witness: its reporting route is for anyone who experiences or witnesses unacceptable behavior. There are two paths. She can contact a project maintainer directly through GitHub, or she can open an issue if the report does not need to be private. Since she wants to avoid a public post, direct contact is the one that fits. The Code of Conduct says reports will be reviewed and "treated as confidentially as the reporting channel allows," so the privacy she gets depends on the channel she picks. The README separately warns that the project is not actively maintained or monitored.